On bid days, estimators at a commercial print shop upload bulky PDFs to Claude, and soon afterward even short text questions stop being screened. The shop's error list shows entries like `HTTP 413` · `1.3 MB`.

The shop uses Inference hooks (Claude Enterprise only) with file checks, which are in beta, and has **Send file content** on. Its AI security server refuses big request bodies with HTTP `413`, and that response counts as a failure. Repeated large uploads can therefore trip the circuit breaker, which halts all checks. Prompts as well as files then fail or go uninspected, according to the **Failure handling** setting.

The preferred fix is to make the server accept the full request size. If the developer can't raise that limit, he should lower **Largest file size (MB)** until file frames stay under what the server accepts.